Farid has several Claude Code mods installed, including one he wrote to change a setting through a `settings.read` hook. His change has no effect, and the debug log from `claude --debug` shows no error for his mod. It does contain a line about a colleague's mod, whose name is followed by this text:

```text
answered settings.read without next()
```

What the line means for him depends on order. If the named mod runs before his, his `settings.read` hook didn't run when that line was logged, which accounts for both the missing value and the missing error. The step to take is turning the named mod off. If Farid is in an organization that deployed that mod, he asks his administrator to turn it off instead.